**Q:** I assumed the worldwide routing option for Claude on Amazon Bedrock is the expensive tier, so I've avoided it. Am I saving money?

**A:** No. Global endpoints, which you select with the `global.` prefix on the model ID, carry no pricing premium, and they're the recommended option for Claude on Bedrock. They route each request dynamically to regions that have available capacity, which provides maximum availability and uptime. They suit applications where data residency is flexible. The premium belongs to the other type: regional endpoints cost 10 percent more than global ones on Claude 4.5 and later models outside AWS GovCloud, and they're required for data residency and compliance requirements. Confirm that your model offers a global endpoint, since endpoint types vary by model.